**If I attach another folder with `--add-dir`, its plugin settings only count after I've trusted that folder itself, correct?**

Correct, starting with Claude Code 2.1.319. A directory passed with `--add-dir` contributes two settings only once that directory's own trust dialog has been accepted:

- `extraKnownMarketplaces`
- `enabledPlugins`, in interactive sessions

The qualifier "in interactive sessions" is attached to `enabledPlugins` alone. The trust that counts belongs to the added directory, so having accepted the dialog for your starting folder is not what unlocks these settings. If a marketplace or plugin from an added directory isn't showing up, check whether you accepted the trust dialog for that directory.